**Using covered models on the direct Claude API while keeping ZDR elsewhere**

An organization with zero data retention (ZDR) that calls the Claude API directly through Claude Platform can adopt covered models (Mythos-class and other designated models, which require 30-day retention of prompts and outputs) without giving up ZDR everywhere. Retention is switched on only for the workspaces that will use these models, and the remaining ZDR-enabled workspaces stay as they are. The setting is in the developer console under Workspace > Manage > Privacy Controls.